Three separate instructions scattered across an OpenAI-style conversation reach Claude as one block of text. Say the first message sets a persona, a `developer` message after turn two sets a tone, and a final `system` message sets a format. Anthropic's OpenAI SDK compatibility layer concatenates them with one newline (`\n`) between each and places the result ahead of the whole conversation, in the top-level `system` field of the Claude API. This behavior, called system/developer message hoisting, stands out because most other OpenAI SDK inputs translate straight into Claude API parameters.